# Textbook passage: adding a header is half the job

In the Anthropic SDK releases for Claude API version `2026-10-21`, a client's API key travels in `Authorization`. A developer whose gateway reads `X-Api-Key` may add that header and stop there. In TypeScript and Go the complete configuration has a second part, which removes `Authorization`.

The TypeScript SDK v1 (`@anthropic-ai/sdk`) expresses both parts in `defaultHeaders`, the headers applied to the client's requests:

```typescript
const client = new Anthropic({
  apiKey,
  defaultHeaders: { "X-Api-Key": apiKey, Authorization: null }
});
```

Without `Authorization: null`, the key would go out in `Authorization` in addition to `X-Api-Key`.

The Go SDK uses two options:

```go
client := anthropic.NewClient(
	option.WithHeader("X-Api-Key", apiKey),
	option.WithHeaderDel("Authorization"),
)
```

Here no key is passed as a credential, yet one may exist in `ANTHROPIC_API_KEY`. `option.WithHeaderDel("Authorization")` keeps that environment key from accompanying the hand-set one.

`Authorization: null` has a second use in TypeScript. When a proxy supplies the credential and the client holds none, the client has to say so. SDK v0 accepted either `"X-Api-Key": null` or `Authorization: null` in `defaultHeaders` for that purpose; v1 recognizes only `Authorization: null`.

Both languages share one exception. The environment work poller and worker are handed a key of their own. In TypeScript they leave the `X-Api-Key` and `Authorization` default headers out of their requests. In Go, `environments.WorkPoller` and `environments.EnvironmentWorker` omit a hand-set `X-Api-Key`. A gateway that depends on the client-level header will therefore not find it on traffic from these components.